Eight dimensions make up an enterprise's readiness for AI transformation, according to Anthropic. Leadership and funding appear as executive commitment and as budget and resources. The technical side is covered by data infrastructure, technical capabilities and AI/ML maturity. Change management, cross-functional collaboration, and risk and compliance complete the list. An organization scores itself on each of the eight in the organizational readiness assessment matrix of Anthropic's Enterprise AI Transformation Guide.